**Adopting a freshly released Claude model on Managed Agents**

A new Claude model has shipped and you want an existing agent on it. With Claude Managed Agents, which is in beta, the agent's definition is stored and versioned on the server, so the switch is an edit to that definition. Sessions pick up the new model starting with the next one created, apart from some cases in which the old model is kept. The field to edit is `model`, which the C# and Go SDKs call `Model`.